**Q: When can I add a runtime check in anthropic-sdk-php without a reviewer objecting?**

The repository's REVIEW.md flags as Important a new runtime check of an API response, including a model's tool input, or a new runtime type check of input the caller's types cover, where the code could go on without it. A clearer error for a value that would fail anyway is not a reason, and neither is being more idiomatic or more robust.

Four cases are exempt:

- a null check on an optional value;
- a value that decides a security or permission question;
- a tool runner parsing a model's tool input into the tool's declared type;
- reading into an error body that may not be an object, where that read would otherwise throw. The fields read still pass through as-is.